Three event types in Claude Managed Agents (beta) end in `.message`, and the part before the dot tells them apart: `user.message`, `system.message` and `agent.message`. Two others, `session.status_idle` and `session.error`, share a prefix and differ after the dot. The first part is called the domain and the second the action, which gives the naming convention for session event type strings its written form, `{domain}.{action}`.